**Is App Attest a login system?**

*If App Attest "authenticates" calls to Claude, can I drop my sign-in screen?*

No. App Attest vouches for the app, not the person holding the device. What Anthropic learns is that an installation is a genuine, unmodified build of the app you registered.

When a Swift app uses `.appAttest` in Claude for Foundation Models (beta, OS 27), the access token it receives is deliberately narrow. It is scoped to your workspace, it expires after 1 hour, and it can do only two things: send messages and count tokens. It carries no end-user identity. If a feature depends on who the user is, that per-user logic has to live in your app, so keep the sign-in screen if you need it for that.